An operations analyst at a freight company wants an AI agent that follows her written procedures. She can explain the rules clearly in English and knows a little TypeScript, and she would prefer an open source tool. Vercel's Claude Marketplace listing points to eve, which it describes as "the open source framework for building frontier agents in plain English and TypeScript." To start building an eve agent with Claude, she runs this command:

```
npx skills add vercel/eve
```

The two languages that eve uses match the skills she already has. Once the agent is ready, the listing says, Vercel ships eve agents to production in seconds, so building happens with Claude and deployment happens on Vercel.